When the minimum Python version of a project rises, code gated on the version is easily overlooked. The CLAUDE.md guide of Anthropic's Python SDK (anthropics/anthropic-sdk-python) gives that reason for favoring backports from `typing_extensions` over such gates. The guide also accepts just two justifications, an optional dependency or a real import cycle, for quoting an annotation or for placing an import under `TYPE_CHECKING`.